If Bash commands in Claude Code see the variables your hooks persisted but PowerShell commands (v2.1.296 or later) see none, one possible cause is a disallowed line in `CLAUDE_ENV_FILE`. One such line is enough to withhold every variable from PowerShell. A `source` command does it, as do the `$'...'` strings from `direnv export bash` and the unescaped `$PATH` here:

```bash
export PATH="$PATH:./node_modules/.bin"
```

Only blank lines, `#` comments, and plain assignments pass. To confirm this cause, run `claude --debug` and look for `Session environment is not all plain assignments`.